**Quiz answers that slip in through the prompt**

Ms. Okafor drafts programming exercises with Claude Code and keeps her solutions in `answers/`, so that the hints Claude writes don't copy them. She checks every prompt by hand in case she attaches a solution by accident.

A `Read` deny rule such as `Read(answers/**)` also covers attachments. Claude Code matches each one on either the named path or the file it resolves to through symlinks, and leaves matches out of the conversation:

- `@`-mentioned files or directories. A refused file leaves nothing behind, and a directory's listing omits the covered names.
- Images whose path she pastes or drags into the terminal prompt.
- Files Claude Code re-reads after they change on disk.
- The selection and open-file context that a connected IDE shares with a terminal session.

The IDE coverage is best-effort only, so an answer file open in her editor still needs her attention.